Workload Identity Federation (WIF) on the Claude Platform is compatible with the Admin API, which is used for organization management. WIF relies on federation rules, each of which binds an external identity to a service account, and these rules can be configured for least-privilege access by means of fine-grained scopes. Anthropic describes this under the aim of running a whole organization without static keys.